**Filtering chat project activity by RBAC group membership**

A user who belonged to an RBAC group for only part of a UTC day still counts as a member for that day, which is called time-of-usage attribution. The group can be named by a bare UUID or by the `rbac_group_...` id that responses and the spend-limits API emit. Projects and users, by contrast, are named by their tagged ids, `claude_proj_...` and `user_...`. These rules govern the `rbac_group_id`, `project_id` and `user_id` dimensions of `filter[]` on the Claude API's beta Get Chat Project Usage endpoint, open to Claude Enterprise organizations with a `read:analytics` key.

```
GET /v1/organizations/analytics/apps/chat/projects?filter[]=rbac_group_id:{id}
```